A script that manages members of a Console or API organization cannot make someone an `admin`, because that role cannot be assigned through the Claude API. It can set a member's organization role to `billing`, `claude_code_user`, `developer` or `user`. Those four are the values that Console and API organizations accept in the `role` body parameter of Update User, the endpoint at `POST /v1/organizations/users/{user_id}`.